**I'm new to this. When Anthropic pitches Claude Code for modernizing legacy software, is it just saying the AI writes new code for you?**

No, code generation is only one of three ingredients in Anthropic's description. According to Anthropic's code modernization page, Claude Code combines AI code generation with deep codebase understanding and with enterprise-grade security. Anthropic says this combination is meant to transform how organizations approach code modernization, the work of updating legacy codebases. The company's claim puts an understanding of the existing code and security for enterprise use alongside the ability to produce code.